While fixing a signup form, a front-end developer named Hana keeps jumping between her terminal and her browser. She clicks through the page herself, then types a description of what happened back into Claude Code. She would rather drive the browser from the place where she is already working.

Claude in Chrome fits that goal. Claude Code 2.0.72, released December 17, 2025, added the feature, labeled Claude in Chrome (Beta), to let you control your browser directly from Claude Code. It works together with the Chrome extension, found at https://claude.ai/chrome, so Hana needs that extension alongside Claude Code. She should keep in mind that the feature was released as a beta, and she can run `claude --version` to confirm she is on 2.0.72 or later.